A ticket may spend most of its length on frustration with website pop-ups while the actual request is help reaching account information. Finding that core intent and need is the job Anthropic's example routing prompt gives Claude, and it does so through a clearly defined role. The first sentence of the prompt tells Claude, "You will be acting as a customer support ticket classification system." In that role, Claude is asked to analyze each request carefully and to consider what the customer is asking for or has concerns about.